`redacted_thinking` blocks are Claude API content blocks that hold encrypted data for reasoning redacted for safety, and they have no text field. With the `thinking-token-count-2026-05-13` beta header, such a block can still receive `thinking_delta` events that carry `estimated_tokens`, an approximate count of reasoning tokens. An application that assembles blocks from stream events with its own code has to accept these events even though the block has no text field.